Internal use only (unless Anthropic approves offering it to customers), no HIPAA readiness, and no mixing with some Anthropic access programs: these limits govern Enterprise Frontier Safeguards on Claude Models on Google Cloud (Anthropic managed). The Cyber Verification Program is compatible. List the programs your organizations use for your Anthropic account team or Anthropic support. The feature is in beta and restricted to eligible organizations, so apply first if Anthropic hasn't approved yours. It's provided under your Anthropic agreement, for example the Internal use only terms, the Commercial Terms of Service and the Service Specific Terms.